**Before and after: repairing a reconnect routine for Managed Agents (Ruby SDK)**

A Ruby service rejoins a running Claude Managed Agents session (beta API, `client.beta.sessions`) after losing its connection. Its first version read the history, then opened the stream, then printed whatever arrived. Three changes fixed it.

**Change 1: swap the first two calls.** A stream carries only events that occur after it opens, so listing first leaves a window that neither call covers. The repaired code calls `stream_events` first. New events buffer on the open stream while `list` pages through the past, and live tailing waits until the listing has finished.

**Change 2: remember IDs.** An event may now appear both in the history and on the stream. Each event's `id` identifies the repeat.

```ruby
require "set"

stream = client.beta.sessions.events.stream_events(session.id)

seen_event_ids = Set.new
client.beta.sessions.events.list(session.id).auto_paging_each { |past| seen_event_ids << past.id }

stream.each do |event|
  next if seen_event_ids.include?(event.id)
  seen_event_ids << event.id
  case event.type
  in :"agent.message"
    event.content.each { |block| print block.text }
  in :"session.status_idle"
    break unless event.stop_reason.type == :requires_action
  else
    # ignore other event types
  end
end
```

**Change 3: look for an unanswered pause.** The snippet above collects IDs only, which is not sufficient when tool calls can pause. A call whose `evaluated_permission` is `ask` may have been issued while the service was disconnected. Its ID is now in the set, so the tailing loop would skip it. The service therefore inspects the listed history for an `ask` that has neither a confirmation nor a result, and answers it with a `user.tool_confirmation` event, as it would a live one.

During tailing, an idle event with stop reason `requires_action` leaves the loop running. Each paused call is answered at its own tool-use event.